**Exercise: find the faults in this stop-reason handling**

The fragment comes from a manual streaming tool loop in the Anthropic Python SDK, just after `response = stream.get_final_message()`. `run_all` stands for the code that executes tools.

```python
if response.stop_reason == "max_tokens":
    raise RuntimeError("truncated")
tool_uses = [b for b in response.content if b.type == "tool_use"]
if not tool_uses:
    break
run_all(tool_uses)
```

**Fault 1: pauses are ignored.** `pause_turn` signals that a server-side tool used up its iteration limit. It needs handling first: append the assistant turn, send no tool results, and request again.

**Fault 2: a refusal can execute a tool.** A refused turn may hold a `tool_use` block that stops mid-input. Such a block must never run, so `refusal` exits the loop just as `end_turn` and a response without tool calls do.

**Fault 3: `max_tokens` is tested too early.** Placed after the exit for turns without tool calls, it raises only when the cut-off turn contains them. That case is dangerous because truncated input parses into a partial object that looks valid. The remedy is a retry with a higher `max_tokens`.

**Fault 4: other stop reasons fall through to execution.** `schema_enforcement_failed` means that the output never matched the schema and should raise, as should any leftover value besides `tool_use`.

Corrected order:

```python
if response.stop_reason == "pause_turn":
    messages.append({"role": "assistant", "content": response.content})
    continue
if response.stop_reason == "schema_enforcement_failed":
    raise RuntimeError("output never matched the schema")
tool_uses = [b for b in response.content if b.type == "tool_use"]
if response.stop_reason in ("end_turn", "refusal") or not tool_uses:
    break
if response.stop_reason == "max_tokens":
    raise RuntimeError("tool input truncated; retry with a higher max_tokens")
if response.stop_reason != "tool_use":
    raise RuntimeError(f"stopped early: {response.stop_reason}")
```

Input validation still follows before anything runs.